# Config review: an `env` block meant for Claude Desktop local sessions

A teammate who uses the Code tab of Claude Desktop, signed in with a Claude account, proposed this `~/.claude/settings.json`. The aims were a longer timeout, traffic through a gateway, and a key for the project's dev server.

```json
{
  "env": {
    "API_TIMEOUT_MS": "1800000",
    "ANTHROPIC_BASE_URL": "https://gateway.example.com",
    "PAYMENTS_API_KEY": "your-key"
  }
}
```

**General comment.** None of the three lines achieves its aim. The first two name variables that Desktop sets on its own, and in a local session Claude Code ignores a settings-file value for either of them.

**`API_TIMEOUT_MS`.** Desktop gives every local session `900000`, a 15-minute timeout. Work that needs more time belongs in the terminal: install the Claude Code CLI, set the variable in your shell, and run `claude`.

**`ANTHROPIC_BASE_URL`.** With a Claude account signed in, a local session is pointed at Anthropic's API host. Remove this line and set up Desktop's third-party inference configuration, which is the way to use a gateway.

**`PAYMENTS_API_KEY`.** Keeping the secret out of a committed `launch.json` is the right goal, but dev servers don't get variables from `~/.claude/settings.json`. A saved environment wouldn't deliver it either. Move the key to your shell profile as an export on macOS or Linux, to your user or system environment variables on Windows, or to the local environment editor on any platform where you can open it. Restart Desktop afterward.